An object that has just been deleted at the 28-day mark is not yet permanently gone from a customer-owned Google Cloud Storage bucket. At least one more day passes before permanent removal, and the bucket's own lifecycle rules carry out both stages. This sequence of deletion followed by permanent removal describes Sealed Safety Data (prompts, responses, and model reasoning in Anthropic's encrypted format), which Enterprise Frontier Safeguards, a beta offering, writes to that bucket.